At a law firm, a practice manager keeps track of which staff members are linked to each partner's Zoom account as helpers. When people change roles she needs to add a link, review existing ones, and clear either one entry or the whole set.

Zoom's Users API has two related resources here, assistants and schedulers. The granular OAuth scopes reference in the partner-built Zoom plugin (anthropics/knowledge-work-plugins) lists these scopes, the OAuth permission strings per endpoint, each in unsuffixed, `:admin` and `:master` variants:

```
Add assistants         user:write:assistant
List user assistants   user:read:list_assistants
Delete assistant(s)    user:delete:assistant
List user schedulers   user:read:list_schedulers
Delete scheduler(s)    user:delete:scheduler
```

Removing one entry and removing all share a scope. "Delete a user assistant" and "Delete user assistants" both list `user:delete:assistant`, and "Delete a scheduler" and "Delete user schedulers" both list `user:delete:scheduler`.